**We generate a sales report with Claude each morning. I don't know ahead of time how many products or regions it'll cover. Can one XML layout in the prompt handle that?**

Yes. Give Claude a skeleton with nested sections, sample values and repeat markers:

```xml
<report>
    <summary>
        <metric name="units_sold">0</metric>
    </summary>
    <top_products>
        <product>
            <name>Product Name</name>
            <revenue>$0.00</revenue>
        </product>
        ...
    </top_products>
    <regional_performance>
        <region>
            <name>Region Name</name>
            <growth>0.0%</growth>
        </region>
        ...
    </regional_performance>
    <action_items>
        <item>Action item.</item>
        ...
    </action_items>
</report>
```

The `...` after an element signals that the element repeats, which covers your varying number of products and regions. Sample values show each field's format: `$0.00` for money, `0` for counts and `0.0%` for growth. Introduce the skeleton with a line such as "Structure the report like this:".